**At what point during setup does the Claude for Manufacturing plugin work out what my ERP holds, and where do those answers end up?**

It happens in Step 1 of the `onboarding` skill. Claude for Manufacturing, a plugin in Anthropic's claude-plugins-official GitHub repository, has that skill load its `erp-scope.md` reference once the ERP is live or its exports are in hand. Each answer is written into the `### ERP scope` section of the `## Plant context` block, which is described in `config-profile.md`. The answers are recorded because each one replaces a guess that a skill would otherwise have to make every time it runs, such as which items belong to the plant or which field holds a cost.